**Where Claude Code shows sites that the sandbox blocked**

To see which sites the sandbox stopped a command from reaching, look directly under that command in Claude Code. For a command running in the background, the notice that reports its end states how many sites were blocked. There is no separate line above the input to check, because Claude Code 2.1.354 (December 21, 2026) took out the line that read "Sandbox blocked".